A graduate student is building his first bulk job to have Claude classify 2,000 paper abstracts by field. Faced with a long list of settings, he wonders how few he can get away with.

In the Message Batches API (`POST /v1/messages/batches`), each request has a `params` object holding its Messages API creation parameters. Three of them are required: `max_tokens`, `messages` and `model`. A minimal `params` looks like this, with `<model name>` replaced by his chosen model:

```json
{
  "model": "<model name>",
  "max_tokens": 20,
  "messages": [{"role": "user", "content": "Which field is this abstract from? ..."}]
}
```

The parameters `cache_control`, `container`, `diagnostics`, `inference_geo`, `metadata`, `output_config`, `service_tier`, `speed`, `stop_sequences`, `stream`, `system` and `thinking` are all optional. He can leave them out at first and add, for example, a `system` prompt later if the classifications need more context.